**`unstable_v2_createSession()`**

`unstable_v2_createSession()` created a session, the V2 object for interactions beyond a single prompt, in TypeScript Agent SDK 0.2.x or earlier. Version 0.3.142 removed it. The function took an options object with the model. The code then awaited `session.send()` and iterated `session.stream()`.

```typescript
import { unstable_v2_createSession } from "@anthropic-ai/claude-agent-sdk";

await using session = unstable_v2_createSession({
  model: "claude-opus-4-7"
});

await session.send("Hello!");
for await (const msg of session.stream()) {
  // handle each message
}
```